A prospect who writes at 9pm can receive an answer with two real meeting times, recorded in the business's CRM by morning. That after-hours coverage is possible because Claude can handle inquiries at any time of day, while the owner still sets the frequency of approval requests. Anthropic offers it as the lead-response workflow within Claude for small business.